Searching a Claude Code conversation with the terminal's `Cmd+f`, or selecting from it in tmux copy mode, works normally when the conversation sits in the terminal's native scrollback. Fullscreen rendering, a research preview, holds it in the alternate screen buffer instead. The display mode that leaves the conversation in native scrollback is Claude Code's classic renderer, selected with `/tui default`.